A marketing agency runs a website audit agent on Managed Agents. Its long sessions carry the same instructions from step to step, and a developer files a ticket: find the switch that stops repeated context from being processed from scratch.

The ticket can be closed with no code change. In Managed Agents, prompt caching, which lets the API resume from an already-cached prompt prefix, is always on and needs no opt-in. Cache entries use a 5-minute lifetime by default. To see it at work, the developer can look at the session's usage, where cache reads and cache writes show up.

The agency's other tool, a headline generator that calls the Messages API directly, is a different case. The Messages API requires opting in with `cache_control`, either at the top level of the request or on individual content blocks.